`claude plugin details <name>` is a Claude Code shell command, run outside a session, that reports two things about a plugin: its component inventory and its projected token cost. The `<name>` argument takes either a plain plugin `name` or the qualified `name@marketplace` form, and the qualified form is the one to use when two marketplaces offer the same name. The plugin must already be loaded. This call inspects an installed plugin named `formatter`:

```bash
claude plugin details formatter
```